**Do transcripts, summaries and cases in an EFS bucket all share one expiry clock?**

They follow different rules in the Enterprise Frontier Safeguards (EFS) Terraform setup for Amazon S3. An expired file first becomes a noncurrent (earlier) version.

- **Transcripts** expire after `transcripts_expiry_days` (1 to 28, default 28; change it only if Anthropic gives you another number). The noncurrent version goes 3 days later.
- **Review summaries** expire after whichever of `transcripts_expiry_days` and `review_expiry_days` is shorter, staying noncurrent at most 3 days.
- **Cases, notices and your responses** expire after `review_expiry_days`, counted from when they're written or replaced, then remain noncurrent for that many days again.

Deleting all of a review file's versions removes it immediately.